The MCP Enterprise Interest Group, which gathers enterprise requirements for the Model Context Protocol, meets once a month in a Working Session that lasts 60 minutes. The meeting is used for use case discussion, pain point cataloging and cross-group coordination. On Discord, the group's channel is #enterprise-ig.